**Q: A user hit the connection-failed screen in Claude for Office. What should I collect from them?**

Have them click **Copy error details** on that screen and send you the result. The `debug` command of Anthropic's claude-for-msft-365-install plugin tells Claude always to start from this paste when the admin has one, because it carries everything. It holds the provider, a build SHA, a friendly message, the values the add-in actually sent, the values in the deployed manifest, and the underlying SDK or HTTP error:

```
Claude for Office connection failed (<Provider>)
Build: <sha>

<friendly message>

Request:
  <key>: <value actually sent>
  ...

Manifest params:
  <key>: <value the deployed manifest carries>
  ...

Raw error:
<SDK/HTTP error>
```